**A colleague told me the Juniper Square plugin for Claude is just a connector, with nothing else bundled in. Is that right?**

No, your colleague has only part of it. The Juniper Square plugin for Claude does include a connector, named Junipersquare, which connects to `mcp.junipersquare.com`. Alongside that connector it includes six skills:

- `capital-call-follow-up`
- `contact-import`
- `data-room-builder`
- `document-coverage-audit`
- `entity-org-chart`
- `investor-tearsheet`

Each skill handles one job: following up on capital calls, importing people into the Juniper Square CRM, building offering data rooms, auditing whether investors received their documents, charting investment entities, and preparing one-page tearsheets for meetings. So the plugin on the Claude marketplace has one connector and six skills in total.